# Design note: accounting for code execution in a Claude API data agent

**Context.** Our agent answers numeric questions about a large ledger over many turns. In an agent loop, intermediate tokens (screenshots taken before a click, thinking blocks that precede tool calls) reappear in every later turn's input if nothing removes them, so spend compounds. We want the ledger's contents never to become part of that growing context.

**Decision.** The ledger is uploaded through the Files API and queried through the code execution tool, a sandbox in which Claude runs code.

**Evidence.** The Claude Cookbook's cost optimization guide of August 9, 2026, with Opus as its default model, compared both routes on a 5,000-row CSV. Pasting the file consumed 135,201 input tokens and cost $0.6824. The sandbox route consumed 19,764 input tokens and 1,790 output tokens and cost $0.1436, a 79% reduction when only tokens are counted.

**Prompt rule.** We append the instruction that guide used to each question:

```text
Write a single pandas snippet that reads the mounted CSV, filters, and prints
only the numeric total. Do not preview, describe, or print any rows or columns
of the data itself.
```

It requests one script and one printed number, with no previews or descriptions of the table.

**Cost model.** Tokens are not the whole bill. Code execution also charges for container time, at an hourly rate that applies beyond a free monthly allowance, and the 79% figure excludes it. For a single query like the one above the amount is negligible. Our forecast carries container time as its own line because we expect to use the tool heavily.